**A club treasurer's worry about a long analysis**

Members of an astronomy club upload years of observation logs, and an agent on Claude Managed Agents searches them for variable stars. The treasurer has two questions for the developer: can a long run spend far beyond what the club set aside, and is the session ended if the money runs out halfway?

Creating the session with a budget answers both. Ahead of each model request, the platform checks whether the consumed list cost, which is the cost it tracks for the session, has reached the cap. If so, it pauses the thread that was about to make the request. The session then goes idle with `stop_reason: budget_reached` and is not terminated. A request that is already under way can still carry the total across the cap. The budget amount is given in cents, so "500" means $5.